**Session budgets in Claude Managed Agents**

In Claude Managed Agents, a session is a stateful interaction with a pre-created agent. An optional session budget puts a hard ceiling on what one session can spend, and it is set when the session is created.

The ceiling is measured in list cost. The platform continuously prices everything the session consumes at public list rates, and that running total is the session's list cost. It has three components:

- model tokens, at the list price of each model that served them
- web searches, at $10 per 1,000
- session running time, at $0.08 per hour

List cost is different from a contracted price. An organization with negotiated discounts still reaches the cap when the list-price total does, and its billed spend may be lower than the cap suggests.

Enforcement works as a gate in front of model requests. Before each one, the platform checks whether consumed list cost has reached the cap and pauses the thread if it has. A request that starts below the cap and crosses it runs to completion. As far as this gate is concerned, the final figure can exceed the cap by at most one model request per running thread. The budget is therefore a bound on new work and does not stop spending at an exact amount.

Reaching the cap does not terminate the session. `terminated` is an irreversible, unusable state, while a session at its budget pauses and moves to `idle` with `stop_reason: budget_reached`. Its history and its sandbox are preserved. When the budget is changed or removed, the paused work resumes automatically.